**Logged request and response for an authorization server escalation**

The request and response your server logged are the records to include when you escalate an authorization server connection problem in Claude Tag federated agent access to your Anthropic account team. A rejected grant shows up as a `POST` to the token endpoint answered with a 4xx, typically `{"error":"invalid_grant"}`. Never send a token itself. The grant request carries Claude's identity token in `assertion`, so leave that value out of the copy you share.